**Download skill** saves a custom skill from the standalone Claude Science app, as long as you still have app access. Open **Settings > Skills**, select the skill, choose **Download skill** from its menu, and repeat for each one. Skills marked **Draft** can't be downloaded, but their folders can be copied from the **skills** folder inside your **orgs** folder. Specialists are saved by hand: open **Settings > Specialists**, select one, copy its **Instructions**, and note its description, skills, and connectors. Do that for every Specialist.